**We mislabeled a project as `CC-4410` for the first half of the month. Once I correct the tag, the old spend moves to the right code, yes?**

It stays where it was. In Usage and Cost Analytics API reports, usage counts toward the tag value that its claude.ai project carried at the moment the usage occurred. Changing a project tag doesn't shift earlier usage, and neither does setting or removing one. The first half of your month keeps reporting under `CC-4410`. Because project tags aren't retroactive, put the correct tag on a project before anyone starts working in it. Grouping by project tag is a beta feature, available only to Claude Enterprise organizations that have access to project tags.